**Q: Reviewing a colleague's Python tool loop for Claude. There's a branch that throws on a schema-related stop reason. Couldn't it go ahead and run whatever tools came back?**

Keep the branch. On the Claude API, a `stop_reason` of `"schema_enforcement_failed"` says that the output never matched the schema. A manual streaming tool loop should treat that as an error and execute nothing from the turn. With the Anthropic Python SDK, the check goes after `stream.get_final_message()` and before any `tool_use` blocks are gathered:

```python
response = stream.get_final_message()

if response.stop_reason == "schema_enforcement_failed":
    raise RuntimeError("output never matched the schema")

tool_uses = [b for b in response.content if b.type == "tool_use"]
```

Raising here gives the caller a specific reason for the failure. Without it, a response that has no tool calls could leave the loop through its normal exit.